A consultant who passes leads to a software vendor, and sometimes receives leads back, wonders whether a Claude plugin can handle that exchange. EULER, a partner program plugin in the Claude marketplace, includes five tools related to referrals among its 24:

- `referrals`
- `submit_referral`
- `get_outbound_form`
- `send_outbound_referral`
- `resolve_referral`

Four of the five carry the word referral in their names. The fifth, `get_outbound_form`, shares the word outbound with `send_outbound_referral`. EULER's marketplace listing names these tools without describing their inputs, so the consultant can confirm from the list that submitting, sending outbound and resolving referrals each have a named tool. She installs EULER through the Add to Claude button on its marketplace page.